**`TaskCompleted` hook event (Claude Code)**

`TaskCompleted` is the Claude Code hook event that runs while a task is being marked as completed. Hooks are user-defined handlers that Claude Code executes automatically at set points in a session. A handler on this event serves as a gate on closing the task: it enforces completion criteria, for example that the tests pass or that lint checks come back clean, before the task is allowed to close.